**Q: Is it true that the fto-triage skill warns that knowing about a patent and launching anyway can triple damages?**

Yes. The fto-triage skill, Anthropic's freedom-to-operate triage in the ip-legal plugin of the claude-for-legal repository, states two points about patent liability. First, patent infringement is strict liability. Second, willful infringement triples damages under 35 U.S.C. § 284, and the skill says that willful infringement "can follow from knowing about a patent and proceeding anyway." Both statements appear in the "This is not a freedom-to-operate opinion" disclaimer that Claude is told to place at the top of every triage output. The memo also closes with a willfulness note about proceeding without further counsel review.